# Questions administrators ask about Anthropic's BAA

BAA stands for Business Associate Agreement. "The HIPAA configuration" is what the Primary Owner of a HIPAA-ready Claude Enterprise organization applies to Claude Code (local mode) and Claude Cowork (local mode), separately from enabling HIPAA.

**We enabled HIPAA but skipped the configuration, and members can still open Cowork. Is it covered?**
No. Claude Code and Cowork stay usable where an Owner has them turned on, yet Cowork has no coverage in that state. Claude Code is covered only in the terminal and the Code tab of Claude Desktop, and only with zero data retention (ZDR) for Claude Code, an option limited to qualified accounts. Without that ZDR, Claude Code isn't covered.

**With the configuration applied, can we use Claude Tag in Slack?**
Claude Tag is not available. Claude Design (claude.ai/design) and the beta product Claude Science differ in that an Owner can turn them on in Organization settings. The BAA covers none of the three.

**Skill sharing is on. Why can't a member share a skill with a group?**
Under the configuration, the skill sharing setting handles sharing with one member or the whole organization. Groups require Share with groups. An Owner finds both in Organization settings > Plugins & skills, "Policy" tab, and both kinds of sharing fall outside the BAA.

**Can developers on our HIPAA-ready API organization call the Skills API?**
They can't. The Skills API (beta), the Files API (beta) and the Batch API are inaccessible to HIPAA-ready API users and aren't covered.